**Authenticating to Mantle with no per-device preparation**

Devices running Claude Desktop on 3P, which is Claude Desktop pointed at a third-party inference provider, can authenticate to Amazon Bedrock Mantle without any setup work on each machine. The administrator distributes one long-lived bearer token through the managed profile, an option that is available for any deployment on Mantle (the Anthropic-native API surface of Amazon Bedrock). The key that holds this token in the managed configuration is `inferenceBedrockBearerToken`.